When a project ends, an administrator on Claude Platform may want code that lists the organization's workspaces, finds the one for that project, and archives it. When a project begins, similar code can create a workspace and manage its members. All of these actions are API operations, explained in the Workspaces documentation at `https://platform.claude.com/docs/en/manage-claude/workspaces.md`.